**If AI does so much of the work, what does the founder of an AI-native startup actually spend the day on?**

Anthropic's "The founder's playbook: Building an AI-native startup" describes the role as much less individual contributor and much more orchestrator of agents, meaning specialized AI assistants that can read files, run commands, execute code and browse the web. Historically, it says, founders spent most of their time in execution mode: writing code, managing people and handling day-to-day operational work. In an AI-native startup their attention moves up the stack to higher-order work. That work has two parts: generating ideas, and directing the systems that carry them out. By "systems" the playbook means AI agents, tools and whatever small team exists.